**I'm brand new to Claude Managed Agents and the vocabulary is throwing me. What are the main pieces I need to understand?**

There are four core concepts in Claude Managed Agents, Anthropic's hosted runtime for stateful, tool-using agents:

- **Agent**: the model together with its system prompt, tools, MCP servers, and skills.
- **Environment**: a configured container template that covers packages and network access.
- **Session**: a running instance of an agent inside an environment. It carries out a specific task and generates outputs.
- **Events**: the messages that pass between your application and the agent, including user turns, tool results, and status updates.

In a CSV analysis project, for instance, the analyst system prompt belongs to the agent, pandas belongs to the environment, one analysis run is a session, and your request travels as an event.